**Getting an onboarding screening agent deployed**

To stand up a managed agent that parses onboarding documents and screens for sanctions and PEP matches, you set two environment variables and run one script from Anthropic's `anthropics/financial-services` repository:

```bash
export ANTHROPIC_API_KEY=sk-ant-...
export SCREENING_MCP_URL=...
../../scripts/deploy-managed-agent.sh kyc-screener
```

The script path is relative, so these commands are run from the template's own directory, `managed-agent-cookbooks/kyc-screener`. What they deploy is the KYC Screener managed-agent template.